**Q: Claude Tag got a 403 saying "request blocked: this Google credential only works for requests to Google API hosts". We connected a Google Cloud identity, so why is it blocked?**

That HTTP 403 comes from Claude Tag's federated agent access, the feature that connects a gateway, AWS role, Google Cloud identity, or authorization server for Claude to use. It means Claude tried to send your Google Cloud credential to a host that Google doesn't serve. The credential is attached to three kinds of host only: `googleapis.com`, any subdomain of `googleapis.com` (such as `storage.googleapis.com`), and subdomains of `clients6.google.com`. A request that would carry the credential to any other host is refused with this reason.